**Style sheet: which browser toolset names are camelCase in TypeScript?**

Guessing the spelling of an identifier is a common way to break a TypeScript driver for Claude's browser toolset, which is in beta in the Python and TypeScript SDKs. A driver is a subclass of `BetaAbstractBrowserToolset20260801` that operates the browser. Some names change case between the two SDKs, and some stay the same.

*Names that differ*

- The image type of a `BetaScreenshotResult` is `mediaType` in TypeScript and `media_type` in Python. An example driver sets it to `"image/png"` and places base64-encoded PNG content in `data`.
- The tool runner, which runs the agentic loop, is `client.beta.messages.toolRunner` in TypeScript and `client.beta.messages.tool_runner` in Python. Both take the driver instance itself in `tools`.
- Early start lets a call begin before the response ends. TypeScript turns it on with `stream: true` and `runToolsEagerly: true`, and Python with `stream=True` and `run_tools_eagerly=True`.
- A streaming runner yields streams. TypeScript reads a finished message with `await stream.finalMessage()` inside `for await (const stream of runner)`, and Python calls `stream.get_final_message()` inside `for stream in runner`.
- The required state report changes in mechanism as well as in name. TypeScript hands a `browserState` function to `super()` in the constructor, whereas Python defines a `_browser_state(self, context)` method.

*Names that stay snake_case*

The click member is `left_click` in both languages, and its input keeps `tab_id`:

```typescript
protected override async left_click(
  ctx: BetaToolsetCallContext,
  input: BetaBrowserLeftClickInput
): Promise<void> {
  await this.backend.click(input.target, input.tab_id);
}
```

Here `backend` is your own wrapper around a browser automation library. The member returns nothing, and the result that reaches the model (for example `claude-opus-5-6`) is the text "Clicked."